**Worked example: retiring `code_execution_20250522` from an older Claude API integration**

A reporting service still declares `code_execution_20250522`, the Python-only version of Claude's code execution tool, and the team is moving it to Claude Opus 5.6. A model change is the right moment to revisit the tool type, because Anthropic does not guarantee that older tool versions stay compatible with newer models. The advice is to check version support and prefer the newest version that the integration can handle. A migration path exists from the Python-only version to the latest one.

*Step 1: list the candidates.* Three versions are current, and each builds on the one before it: `code_execution_20250825`, `code_execution_20260120` and `code_execution_20260521`. All supported models accept all three.

*Step 2: match needs to versions.* The service has Claude process uploaded files, run calculations and draw charts. That work uses Bash commands and file operations (creating, viewing and editing files, code included) in a secure, sandboxed container, and `code_execution_20250825` already covers it with the same behavior on every supported model. The team also plans to use programmatic tool calling, in which code inside the sandbox calls the request's other tools. That feature and REPL state persistence arrive with `code_execution_20260120`, so the oldest current version is ruled out. The team takes the newest one.

*Step 3: update the request* (Python SDK):

```python
import anthropic

client = anthropic.Anthropic()

response = client.messages.create(
    model="claude-opus-5-6",
    max_tokens=4096,
    messages=[
        {
            "role": "user",
            "content": "Use the code execution tool to compute the month-over-month growth of [120, 135, 128, 160]",
        }
    ],
    tools=[{"type": "code_execution_20260521", "name": "code_execution"}],
)

print(response.to_json())
```

*Step 4: look at the headers.* No `anthropic-beta` header is needed for any of the three current versions. If the old client still sends a legacy code execution beta header, that header remains a valid opt-in.